**Legal name and primary domain: the inputs for a ZDR match**

Two pieces of information about each customer company belong in the list you prepare before finding out who qualifies for zero data retention (ZDR) through your Claude Platform product: the legal name and the primary domain. With those in hand, you can test customers against Anthropic's criteria, a check that covers certain models. One available method runs on systems your company operates, where you compare your customers with Anthropic's eligibility list.